`apply-seccomp` carries out the second stage of the Linux seccomp setup in Anthropic Sandbox Runtime (srt), after bwrap (bubblewrap) has built the outer sandbox. It creates a nested user+PID+mount namespace and remounts `/proc`. Inside that namespace it acts as PID 1, a non-dumpable init/reaper process. Next it forks, applies the seccomp filter through `prctl()`, and execs the user command. The command then runs with all of the sandbox restrictions, plus blocking of Unix socket creation.